To keep a session token from arriving in a Claude Managed Agents (beta) sandbox in readable form, do the token exchange in your own code and store the token it yields in the vault. Letting the sandboxed client run an OAuth client-credentials grant, or a similar exchange, with a vault-held secret means the service's returned token shows up unredacted. The cause is that placeholder substitution on `environment_variable` credentials is outbound only.